A developer at a language-learning app company wrote a shortcut: if a security control has a sign-off attached, count it as handled. After an admin changed a setting, a failing control stayed green in her tool.

The Claude Compliance API's security posture response (`GET /v1/compliance/organizations/{organization_id}/security_posture`) can include an `attestation` that no longer counts. While an attestation is not in effect, the control's `status` and `rating` are what they would be with no attestation. The object still appears, with a `state` other than `in_force` or `null`, if it is a kind the response normally shows. Kinds that the response leaves out remain `null`.

On an automatic control, an attestation is not in effect while the value the check reads differs from the value it was saved on, which explains her case. Her tool should take the result from `rating` and use `state` to describe the attestation.